`httpx_aiohttp` is a package that some projects list in their requirements alongside the `0.x` Anthropic Python SDK. Once a project migrates to v1, that entry should be dropped, because installing the SDK with its `aiohttp` extra, written `anthropic[aiohttp]`, is enough. The SDK's own re-export `anthropic.DefaultAioHttpClient` already points at `httpx2`, the HTTP library that v1 is built on, and keeps working unchanged.

```text
# requirements before
anthropic[aiohttp]
httpx_aiohttp

# requirements after
anthropic[aiohttp]
```